Not every member of a customer's Claude organization can link it to a developer's app. Before sending someone to the approval page for Linked billing (in beta on the Claude API), a support team can ask which role that person has in the organization that will pay. Approval works only when that role is Admin or Billing.